**The Plugin Developer Toolkit (plugin-dev): an overview**

The Plugin Developer Toolkit, known by the identifier plugin-dev, is a development toolkit for building Claude Code plugins. It is listed in the plugin marketplace on claude.com, where it is described as offering skills for creating agents, commands, hooks and MCP integrations, together with guidance on how a plugin should be structured.

Its guidance is divided into 7 specialized skills, each dealing with a part of plugin work. Between them they cover these subjects:

- hook development
- MCP server integration
- plugin structure and settings
- slash command creation
- agent development
- skill authoring

Alongside the skills, plugin-dev ships a body of reference material. The marketplace listing counts 12+ working examples, 6 validation scripts that it calls production-ready, and approximately 21,000 words of documentation.

Three principles run through the toolkit, according to its listing. The first is security-first development. The second is portable configuration, which plugin-dev achieves by using environment variables. The third is progressive disclosure, a set of patterns meant to balance two aims: being efficient with context, and supplying comprehensive guidance at the point when it is needed.